How many opt-ins does a Claude Messages API request need before a `system` message may carry its own `output_config.effort`? Just one. Since this capability, per-message effort, has not yet become part of the standard API, it sits behind a beta header, the mechanism that unlocks experimental features and new model capabilities early. On a supported model, that header is `mid-conversation-output-config-2026-07-01`. With the Python SDK, the argument to `client.beta.messages.create` reads:

```python
betas=["mid-conversation-output-config-2026-07-01"]
```

The exception is Amazon Bedrock (`bedrock-runtime`), where the same string belongs in the body's `anthropic_beta` array.